A developer inherits the server behind a museum's audio-guide scripting agent. The settings file says nothing about where model calls go, yet the agent answers every request, and the developer wants to know who is serving those calls.

On a self-hosted Claude Managed Agents server, the destination for model calls is the `inference.provider` setting, whose environment variable is `CMA_INFERENCE__PROVIDER`. When nobody sets it, the server uses `anthropic`, so that is where the museum's calls are going unless the variable is set in the server's environment.

Five values are accepted:

- `anthropic`, the default
- `bedrock`, for Amazon Bedrock
- `vertex`, for Google Cloud's Agent Platform
- `foundry`, for a Foundry resource
- `gateway`, for your own model gateway

To choose another destination, edit the YAML settings file and restart. On Docker Compose, run `docker compose restart cma-server`, then confirm that `docker compose ps cma-server` shows `healthy`.